Tomás maintains a Claude Code plugin for his company's data team. One morning, colleagues report a new warning about the plugin whenever Claude Code starts, and they ask whether it has stopped working.

His plugin uses the `agent` setting, which Claude Code 2.1.323 deprecated. The setting still applies, so it keeps having its effect for the team. What is new is the warning, which appears in three places: at startup, in the output of `claude plugin list`, and in the output of `claude plugin validate`. Tomás can see it himself with either command:

```bash
claude plugin list
claude plugin validate
```

He can tell his colleagues that in 2.1.323 a plugin's `agent` setting was deprecated without being removed, and that the message they see is the deprecation warning.